**Matching the served version of a Code Artifact to its details**

When an Artifact from the Claude Compliance API's `GET /v1/compliance/apps/code/artifacts` has a `published_version_id`, that value names the version a permitted non-owner would render. The List Code Artifacts example response shows `1741803761-9f3a` there, an opaque string, and the same string identifies an entry in the Artifact's version list. Such an entry gives the version's `id`, its publish time in `created_at` and its title in `name`. That list is the `versions` array. Claude Docs and Claude Sheets have a null `published_version_id` and no entries.